**What the Descript plugin for Claude includes**

The Descript plugin for Claude includes these components under "What's included" in its Claude marketplace listing:

- `article-to-video`
- `batch-edit-recordings`
- `create-clips`
- `create-social-ad`
- `edit-podcast-recording`
- `edit-talking-head-video`

Each one covers a particular editing job for Descript, which is a video and podcast editor that the user directs from Claude by describing the result they want.